Imagine an integration on an API version that predates `2026-10-21`. It sets `temperature`, and its Messages API requests begin returning 400 errors after a model change. The new model is the thing to check. On these older versions, the models that can reject `temperature`, `top_p` or `top_k` are Claude Mythos Preview and the Claude 4.7 and later models. Dropping the parameters and relying on prompting also prepares the code for version `2026-10-21`, where all models reject them.